While customizing a campground reservation bot in C#, a developer needs to put Claude's own reply back into the conversation. She has the response object in hand but doesn't know what shape a request expects.

She is using the C# SDK tool runner (beta). Once she calls `PushMessages()` in the loop, the runner stops appending that turn, so the assistant message is hers to supply. The conversion collects each block's `Json`, serializes the array, and wraps it as message content:

```csharp
var assistantTurn = new BetaAssistantMessageParam
{
    Content = new BetaMessageContentParam(
        JsonSerializer.SerializeToElement(
            message.Content.Select(block => block.Json).ToArray()
        )
    ),
};
```

`message` is the response yielded by `await foreach (var message in runner)`. She passes `assistantTurn` as the first argument to `runner.PushMessages(...)`, followed by a user message with the tool result. The runner does not run the turn's tools in this case, and state should change only on a `tool_use` stop reason.